The Remesh connector for Claude covers the design and launch of research on Remesh, a platform for structured conversations with real participants. With it, a user can turn a research objective into a discussion guide, then build questions and refine them. The connector also lets the user recruit targeted audiences and schedule the conversations. Its marketplace listing groups these abilities under the label "Design and launch."